**`Agent(subagent-name)` deny rules in Claude Code settings**

An `Agent(subagent-name)` rule in the `permissions.deny` array of Claude Code settings stops Claude from starting that subagent with the Agent tool. The text in parentheses must match the subagent's name field, and each subagent gets its own rule. Built-in subagents such as Explore and custom subagents are both covered. This configuration denies one of each:

```json
{
  "permissions": {
    "deny": ["Agent(Explore)", "Agent(my-custom-agent)"]
  }
}
```